**Q: When the agent opens a clinical document through mcp-server-fhir, which formats come back as readable text, and what happens with a PDF?**

The tool involved is `get_document_content`, part of mcp-server-fhir in Anthropic's `healthcare` plugin. It follows `attachment.url` to `Binary/{id}`, on the same origin only, and decodes text-family types in-process: plain text, markdown, HTML/XHTML, RTF/richtext, and the narrative sections of XML/C-CDA. The result has this shape:

```
{id, content_type, text, untrusted: true}
```

Binary types such as PDF, DOCX and images are not decoded and return this instead:

```
{text: null, reason: "binary_not_extracted"}
```

A CDA document that wraps a base64 body counts as binary too. Binary content can be recovered with `save_document_for_extraction` and the plugin's `doc-extract` skill.